Part 3 of `cold-start-interview`, the first-run setup skill in the employment-legal plugin of Anthropic's claude-for-legal repository, covers seed documents and takes about 3-4 minutes. Before requesting any documents, Claude asks one infrastructure question: whether the company has an HRIS (human resources information system) such as Workday, BambooHR, Rippling, ADP or something else that tracks employee leave, and whether legal has read access to it. When legal can read the HRIS, Claude notes the system name. With no HRIS, no legal access or no leave tracking module, it notes "manual".